**Adding an AI assistant to the systems already in place**

An operations director at a financial advisory firm is asked to evaluate an AI assistant. Her first worry is that staff will have to copy information between a new tool and the software they already use. Her second is whether a product that suits one advisor can be rolled out to everyone.

The Claude Marketplace listing for Zocks, the AI assistant for financial advisors, speaks to both concerns. Zocks reads from and writes back to the tools a firm already runs, so data moves in both directions: it takes information from those systems and updates them. The listing names CRMs (customer relationship management systems), plans, and follow-ups as things Zocks keeps current automatically.

On rollout, Zocks says it comes with the controls and reporting to deploy across the organization. That statement is the vendor's own description of its product.